`denyRead` and `allowRead` in Anthropic Sandbox Runtime (srt) accept the same glob syntax on Linux as on macOS. On Linux, though, each pattern is expanded to the entries that exist when the command is wrapped in the sandbox, so a file that appears later is not covered. The expansion lists only directories the pattern can match beneath: `certs/*.pem` lists `certs` alone. This denies every `build/` directory under the current directory:

```json
{
  "filesystem": {
    "denyRead": ["**/build/**"]
  }
}
```